**One bucket selection or two?**

Whether you pick your Amazon S3 bucket once or twice on a workspace's **Data retention** page depends on the platform. Claude Platform on AWS calls for a second selection after **Sealed Safety Data storage**. Claude Platform lets you skip it, but Safety Cases then reach your team only when your organization has access to the Safety Cases API. Making the second selection on Claude Platform also requires a bucket that can receive Transcripts and Safety Cases. In Enterprise Frontier Safeguards (beta), this second Claude Console setting is **Safety Case and Transcript storage**.